Commentary and actions may arrive in the same Claude API response. For instance, `claude-opus-5-6` can say in a `text` block, "I'll open the web browser to find a picture of a cat.", and follow it with a click and then a screen capture:

```json
[
  {"type": "tool_use", "id": "toolu_01WkoTUvSHDzTBu2xnGk8Ep8", "name": "left_click", "toolset_name": "computer", "input": {"coordinate": [512, 742]}},
  {"type": "tool_use", "id": "toolu_017nJn3RgSCkTMwuZDb4uUov", "name": "screenshot", "toolset_name": "computer", "input": {}}
]
```

The click carries a coordinate, and the capture has an empty input. These are member `tool_use` blocks, the individual actions of the computer use toolset `computer_toolset_20260801`.